# Troubleshooting: Claude's SQL executes, but the answer is wrong

**Applies to:** Text to SQL systems modeled on the Claude Cookbook guide "Text to SQL with Claude" (September 23, 2024), in which Claude converts a natural language question into SQL from a schema supplied in the prompt.

**Symptom.** The query raises no error, yet the returned data does not answer the question, or the query reaches the result in a roundabout way. The guide names both outcomes as reasons that Text to SQL is not straightforward to evaluate, and adds that questions range from simple to very complex.

**Check whether stale tables reach the prompt.** When retrieval augmented generation (RAG) picks the schema entries, the guide suggests limiting the lookup to tables queried a certain number of times in a set timeframe. It also suggests ranking the results by how often tables are queried in production.

**Check whether the prompt describes column contents.** Add column statistics: the percentage of empty values, the lowest and highest values of number columns, and the most common values of category columns. Add data quality notes on known issues or special cases in particular columns or tables.

**Check whether catalog knowledge is missing.** Teams that manage data with tools like dbt can include table overviews from dbt `.yml` files, column explanations with calculations or business rules, table relationships and data lineage, and data quality checks and expectations. Update frequency is worth including for time-sensitive queries.

**Check whether Claude knows what the data is for.** Business context covers how the organization uses the data, which types of analyses are common, and which important business metrics are derived from it.